`sk-ant-api01-...` and `sk-ant-admin01-...` are the prefixes of the two key types that can call the Compliance API. The first marks a Compliance Access Key, and the second marks an Admin API key. A key beginning with `sk-ant-api03-...` is a regular Claude API key and does not work on `/v1/compliance/*`. Neither prefix applies on Claude Platform on AWS or on Claude Models on Google Cloud (Anthropic managed), where callers authenticate with the platform's credentials and not with a key.